`zapier.com/llms.txt` and `zapier.com/.well-known/ai-catalog.json` are described in the discovery file of the build-connector skill, part of Anthropic's Small Business plugin, as Zapier's own machine-readable indexes of its discovery surfaces. Those surfaces are the MCP, the SDK and the app directory. The file points Claude to them when it is still unclear which surface to use, and it cautions that they are a map of where to look rather than search tools themselves.